**I'm building logging for failed async tool requests. Which status codes should I expect, and can I tell which block was at fault?**

Expect mostly 400s. The Claude Messages API returns async tool errors, including the ones about the wait tool, as 400 `invalid_request_error`, and it does so before calling Claude. Most of the messages, though not all, open with the path of the block or field responsible. A message that starts with `messages.2.content.0`, for example, points to the first block of the third message.

If you use message threads, log one more case: a request that sends a tool result on a thread can also fail with a 404 `thread_not_found` error.